**Threshold vs. on-demand compaction in the Claude API: is the history handling the same?**

It's reversed, in both block position and cleanup. Each approach yields a `compaction` block containing a summary of earlier messages.

Under threshold compaction, the block follows the messages it summarizes, and the API drops those messages for you.

Under on-demand compaction (beta, header `compact-2026-09-04`), where your application sends `"compaction": {"type": "summarize"}` at a moment it chooses, the block goes first in `messages` and your code removes exactly the summarized messages. Reusing threshold-style handling breaks here: summarized messages left ahead of an on-demand block return a 400 error, `compaction_block_misplaced`, and any left behind it can pass silently and reach Claude again.